**Q: A colleague told me Rippit has just one tool, find_quotes, for dealing with conversations and quotes. Is that the whole set?**

No, `find_quotes` is one of four. The Rippit plugin on the Claude marketplace lists two tools named for conversations, `read_conversations` and `show_conversations_preview`, and two named for quotes, `find_quotes` and `get_quotes_status`. These four correspond in subject to a capability that Rippit's listing describes: Claude can read full conversations to pull the verbatim, word-for-word quotes behind a finding. Rippit also links every finding back to the rows behind it, so Claude can quote the exact ticket, call or document.